On her first week as regional coordinator for a group of hardware stores, Anika inherits her predecessor's search-tracking account. Before looking at any scans or reports, she wants to know which tools deal with the stores themselves, meaning the places being tracked.

The Local Falcon MCP server includes two location tools for that purpose. Local Falcon is a plugin in the Claude marketplace that connects Claude to a Local Falcon account to track how businesses appear across AI search results and traditional map platforms. The location tools are:

```
listAllLocalFalconLocations
getLocalFalconGoogleBusinessLocations
```

Going by their names, `listAllLocalFalconLocations` lists all Local Falcon locations, and `getLocalFalconGoogleBusinessLocations` gets Google Business locations. Locations matter elsewhere in the Local Falcon plugin too: its scheduled campaigns run across multiple locations and keywords, and `addLocationsToFalconGuard` adds locations to Falcon Guard, which monitors Google Business Profiles for unwanted changes.